# Troubleshooting: hybrid search ranks the wrong chunk first

**Symptom.** A hybrid search, which merges results from a vector index and a BM25 index, works well overall but places a less fitting chunk above the one that best answers the question.

**Example.** The Claude Academy course on Claude with Google Cloud's Vertex AI hits this problem with the query "what did the eng team do with INC-2023-Q4-011?". The Software Engineering section of the indexed text mentions both the engineering team and the incident, so it ought to rank higher. With hybrid search alone, the Cybersecurity section still came first.

**Fix.** Add re-ranking, a post-processing step in which the merged results go through an LLM such as Claude for reordering before they are returned. In the course's Python example code, the change to the pipeline is one extra argument to its `Retriever` class:

```python
retriever = Retriever(bm25_index, vector_index, reranker_fn=reranker_fn)
```

Here `reranker_fn` is a function with the signature `reranker_fn(docs, query_text, k)` that sends the question and the candidates to Claude and returns the reordered document IDs. No separate call is needed in the search code, because the function runs automatically after the initial hybrid search finishes.

**Check.** Repeat the query that showed the problem. In the course's test, Software Engineering moved to first place, ahead of Cybersecurity. Claude identified that the user was asking specifically about the engineering team's involvement with the incident.